**`message.text()` is not a history entry under compaction (Rust)**

`message.text()` returns the text of a reply in the Claude API Rust SDK, which suits printing. It leaves out compaction blocks, the content blocks that the beta compaction feature places in a reply. A conversation that stores only that text for the next turn loses those blocks. Appending the message itself preserves them:

```rust
let message = client.beta().messages().create(&params).await?;
println!("{}", message.text());
params = params.add_message(message);
```

Declare `params` with `let mut` so that it can be reassigned.